Lena, a front-end developer for an online cooking school, finds that her layout squeezes the Zoom video box until the picture loses detail. Zoom's web SDKs lower the resolution when the container is too small, so she needs a floor on its size.

The HD video resolution guide in the partner-built Zoom plugin for Claude (anthropics/knowledge-work-plugins repository) shows a helper for this:

```javascript
function ensureHDContainer(container, targetResolution = 720) {
  const minWidth = targetResolution === 1080 ? 1920 : 1280;
  const minHeight = targetResolution === 1080 ? 1080 : 720;

  container.style.minWidth = `${minWidth}px`;
  container.style.minHeight = `${minHeight}px`;
  container.style.aspectRatio = '16/9';
}
```

Passing `1080` sets a minimum of 1920×1080 pixels. Any other value, including the default of 720, sets 1280×720. In both cases the aspect ratio is fixed at `'16/9'`.